**Q: What does the plan from /sprint-planning actually look like?**

The `/sprint-planning` skill in Anthropic's product-management plugin (anthropics/knowledge-work-plugins) uses a Markdown template. It opens with the sprint name, the dates, the team size in engineers and a one-sentence sprint goal:

```markdown
## Sprint Plan: [Sprint Name]
**Dates:** [Start] — [End] | **Team:** [X] engineers
**Sprint Goal:** [One clear sentence about what success looks like]
```

After that header come sections for Capacity, Sprint Backlog, a line comparing planned capacity with sprint load, Risks, Definition of Done (a checklist for finished work) and Key Dates. The bracketed text marks placeholders to be filled with the team's real details.